A ferry operator's timetable-change agent has two runners started, one built on the SDK and one hand-written, yet the liveness number won't move off zero.

That number is `workers_polling` in the work queue stats of Claude Managed Agents (beta). It counts self-hosted workers that polled in the last 30 seconds. Read it from operations tooling outside the worker host, using the organization API key. In Python:

```python
import os
import anthropic

client = anthropic.Anthropic()
stats = client.beta.environments.work.stats(os.environ["ANTHROPIC_ENVIRONMENT_ID"])
print(stats.workers_polling)
```

When it stays at 0, check each case that applies. A worker with an environment key needs both `ANTHROPIC_ENVIRONMENT_KEY` and `ANTHROPIC_ENVIRONMENT_ID` set on its host. A worker that you wrote must send the `Anthropic-Worker-ID` header when it polls for work, because the count includes only workers that send it.